Missing Safety Cases or Transcripts (readable copies of prompts and responses) in an Enterprise Frontier Safeguards (EFS) workspace on Claude Platform can trace back to storage split across two buckets. Delivery might fail under that arrangement. To avoid it, compare the two Admin API storage fields and make sure a single bucket is named in both:

```text
safeguards_storage
transcripts_storage
```